**Porting notes: moving a Claude Admin API script from Python to shell**

A Python script that administers an Anthropic organization through `client.beta.organization` can usually be rewritten with the `ant` CLI, whose Admin API commands start from `ant beta:organization`. Most lines convert by rule. Dots between sub-resources become colons, so `.workspaces.members` turns into `:workspaces:members`. Underscores become hyphens: `api_keys` is `:api-keys`, `rate_limits` is `:rate-limits` and `service_accounts` is `:service-accounts`.

| Python SDK | `ant` CLI | Converts directly? |
| --- | --- | --- |
| `client.beta.organization.retrieve()` | `ant beta:organization retrieve` | Yes |
| `client.beta.organization.api_keys.list` | `ant beta:organization:api-keys list` | Yes |
| `client.beta.organization.workspaces.retrieve` | none listed | No |
| `client.beta.organization.external_keys.validate` | none listed | No |

The first row has no colon suffix because organization info (`GET /v1/organizations/me`) has no sub-resource accessor. The method sits on the root object in Python and on the root command in the CLI.

API keys port completely. Both surfaces list the same two operations for `/v1/organizations/api_keys`, namely `list` and `update`. Watch the limit setting, though: in Python, `limit` is the page size and the iterator fetches further pages, while `--limit` on the CLI's API-key list caps the results.

Two gaps need a decision. For workspaces, the SDK lists `create`, `retrieve`, `list`, `update` and `archive`, and the CLI lists the same set minus `retrieve`. For external keys, which represent customer-managed encryption keys (CMEK), no CLI command is listed at all; every other resource in the endpoint coverage has one. Keep those calls in Python on `client.beta.organization.external_keys`, or send them over REST to `/v1/organizations/external_keys`.